**Five mistaken beliefs about Claude's text editor tool**

Developers give Claude the text editor tool so that it can view, create and edit files instead of only suggesting changes. Each belief below is wrong.

**"Anthropic's servers edit my files."** The tool is client-side, so it executes in your own environment. As for data handling, calls to `/v1/messages` with the `text_editor` tool are eligible for zero data retention (restrictions apply to Covered Models) and are eligible for HIPAA readiness.

**"Only certain Claude models can use it."** It is available on every model. The API that offers it is the Messages API.

**"The newer versions have every command the older ones had."** The `undo_edit` command shipped in the first version, `text_editor_20241022`, on October 22, 2024. Version `text_editor_20250429` removed it on April 29, 2025, and `text_editor_20250728`, released July 28, 2025, did not restore it.

**"Each version added features."** Version `text_editor_20250124` added no capability beyond those of `text_editor_20241022`. It was optimized for Claude Sonnet 3.7, and its change log entry of March 13, 2025 recorded the introduction of standalone documentation for the tool.

**"Its token overhead is the only tool overhead in my request."** That holds only when it is the sole tool. The text editor tool can be combined with other Claude tools, and then your estimate has to include the additional token usage of all the tools in the request.